A majority-class predictor ignores the task and always returns the most common label, and a no-op baseline does nothing at all. Both serve as trivial baselines for auditing an eval built on the Claude API. Score one of them and compare the result with chance. If the baseline comes out well above chance, part of what the eval measures is an annotation artifact, a surface pattern such as question length, keywords or option order, and not the task itself.